**Tool-level `max_tokens` for `advisor_20260301` in Python**

Tool-level `max_tokens` is the hard cap on advisor output in the Claude Messages API advisor tool (beta), through which an executor model consults a stronger advisor model. It counts thinking and text together:

```python
tools = [
    {
        "type": "advisor_20260301",
        "name": "advisor",
        "model": "claude-opus-5-6",
        "max_tokens": 2048,
    }
]
```

Each advisor call is capped independently, and calls within one request do not share a pool. Managed Agents configures the advisor in the agent's `multiagent` block and offers no `max_tokens` option.